**Five minutes of silence kills my stream, but I'm willing to wait a quarter of an hour. What do I change in Java?**

Give the streaming request a `Timeout` object with a longer read limit. By default, the Anthropic Java SDK fails a stream that has started once 5 minutes go by with no data. The `read` value replaces that limit, so pass this as the `timeout` of the streaming request:

```java
Timeout.builder().read(Duration.ofMinutes(15)).build()
```

With that setting, the stream tolerates 15 minutes without data. To remove the limit altogether, use `Duration.ZERO` as the read value, which means no limit. Don't substitute a plain `Duration` as the `timeout` for this purpose. A value such as `Duration.ofSeconds(30)` is a timeout for the whole request, and it ends any stream that runs longer than that.